Dana, a project coordinator, types a slash in her assistant app and sees a column of plain text commands from several connected Model Context Protocol (MCP) servers. They all look alike, and she has twice run a command from the wrong one.

This is the problem MCP proposal SEP-973 (created 2025-07-15, status Final) set out to fix. At the time, implementations exposed only namespaced metadata, which forced clients to display generic labels with no visual cues. The proposal added optional `icons`, which make it immediately clear which tool or resource source is in use, for example beside a tool in a slash command interface. It also added `websiteUrl`, a link that lets a client send users to more information with a single click. Servers supply these fields and clients can display them; the current MCP specification holds the authoritative requirements.